Anthropic's doc-coauthoring skill, a document-writing workflow for Claude in the anthropics/skills repository, asks users to describe changes, but it also covers direct edits. If the user edits the document themselves and asks Claude to read it, Claude is told to mentally note the changes they made and keep them in mind for future sections. The skill's reason is that such changes show the user's preferences.